"High-level financial numbers from context" is the phrasing that the Claude Cookbook tutorial "The chief of staff agent" (September 12, 2025) gives as an example of an explicit prompt instruction. In that Python Claude Agent SDK notebook, which uses `claude-opus-5-5`, the wording signals that the agent should answer from the simplified summary in CLAUDE.md, its memory file (about $500K burn and 20 months of runway), instead of the month-by-month figures in a CSV file.